`zoom_rooms:read:digital_signage_library_playlists:admin`, along with its `:master` variant, is the granular OAuth scope that the Zoom plugin's scopes reference assigns to four Zoom Rooms endpoints: List Digital Signage library playlists, Get Digital Signage library playlist, Get Digital Signage library playlist content items, and List Digital Signage library playlist published rooms. The plugin lives in the anthropics/knowledge-work-plugins repository.

```
zoom_rooms:read:digital_signage_library_playlists:admin
zoom_rooms:read:digital_signage_library_playlists:master
```